**The same summary shape from one pass or many chunks**

Whether a sublease agreement is summarized in a single Claude API request or chunk by chunk, Anthropic's Python example requests an identical layout. Each section sits under its own XML header and contains bullets:

```text
<parties involved>
- Sublessor: [Name]
</parties involved>
```

Anything the agreement doesn't explicitly state is to be marked "Not specified", and the reply should start without introductory text ("Do not preamble."). In the chunked version, known as meta-summarization, these rules appear in the merge prompt named `final_summary_prompt`.